**Q: I'd like my Claude Code plugin to check file writes for safety before they go through. Is there a sample I can start from?**

A: The hook-development skill in the plugin-dev toolkit has one. Its example attaches a prompt-based hook, meaning one that an LLM evaluates, to PreToolUse, the event that fires before a tool runs. The matcher is "Write|Edit". The prompt checks four things: system paths, credentials, path traversal and sensitive content. It then asks for 'approve' or 'deny'.

```json
{
  "PreToolUse": [
    {
      "matcher": "Write|Edit",
      "hooks": [
        {
          "type": "prompt",
          "prompt": "Validate file write safety. Check: system paths, credentials, path traversal, sensitive content. Return 'approve' or 'deny'."
        }
      ]
    }
  ]
}
```

For a plugin's `hooks/hooks.json`, wrap this in `{"hooks": {...}}`.